All 35+ controllers in the Zoom Windows Meeting SDK can be used through the same five steps, claims the Zoom plugin's architecture guide. A developer reads the header to find `I[Feature]Controller` and `I[Feature]Event`, writes a listener that inherits the event interface and implements every method, gets the controller with `meetingService->Get[Feature]Controller()`, registers the listener, and then calls controller methods. For audio, the last three steps look like this:

```cpp
IMeetingAudioController* audioCtrl = meetingService->GetMeetingAudioController();
audioCtrl->SetEvent(new MyAudioListener());
audioCtrl->MuteAudio(userId, true);
```

The guide names this sequence the "Universal Formula".